A product manager at a software firm wants her engineers to use an AI coding assistant, but her colleagues assume that a company whose business is security would never let one near its code. She looks for a counterexample.

The Claude Platform customer case study on Palo Alto Networks supplies one. It describes Palo Alto Networks, a large North American company, as the world's largest cybersecurity company. The company uses Claude on Google Cloud, with Google as the partner, to enhance developer productivity across its global engineering organization while maintaining its stringent security standards. According to the case study, the company saw generative AI as a way to stay ahead of both competitors and bad actors, and to deliver secure, high-quality software faster. At the time, it ran Claude 3.5 Haiku and Claude 3.5 Sonnet for different development tasks.